The database behind a public library's reading-suggestion kiosk has a table of Claude models with two columns, one for a short name and one for a long name ending in a date. After filling in all the current models, the developer finds a single value in the second column and suspects missing data.

Nothing is missing. The short name is the alias, and the dated name is the full ID. Of the current Claude models, only Claude Haiku 4.5 has a full ID listed:

```text
Alias:   claude-haiku-4-5
Full ID: claude-haiku-4-5-20251001
```

Both strings identify Claude Haiku 4.5. Aliases are recommended wherever they are available, so the kiosk should send `claude-haiku-4-5` to the Claude API. The dated column can stay empty for the other current models. Filling it with made-up values would produce incorrect IDs, which cause API errors.